Picking a workspace for one customer's Claude API requests comes down to a single check when a platform's customers, called end customers, apply to Anthropic directly for zero data retention (ZDR). The platform runs one workspace with 30-day retention and one with ZDR. Requests stay in the 30-day workspace unless the end customer's user profile shows `active`, and even then only internal use moves over for an end customer that serves Claude to customers of its own. A missing value counts as not active. The field to read is `programs.efs.features.data_retention_exemption.status`.